**Q: Without forcing a schema, what are my options for getting usable JSON out of Claude through prompting alone?**

The Claude Cookbook recipe "Prompting Claude for JSON mode" (published March 3, 2024, run in Python on the legacy model `claude-haiku-4-5`) recaps four techniques, none of which uses constrained sampling:

1. String parsing cuts the JSON out of the surrounding text.
2. Prefill, a partial assistant message that Claude continues, removes the preamble. Only Claude Haiku 4.5 accepts it, and it rules out chain-of-thought reasoning before the JSON.
3. A stop sequence removes text after the JSON.
4. XML tags around each JSON output make collection easy in complex prompts.

Claude Opus 5.5, Claude Sonnet 5.5, Claude Fable 5.1 and Claude Haiku 5.5 answer prefill with a 400. Tags and stop sequences work on every model.